The AthenaHQ plugin for Claude provides account context as one of its key capabilities. Account context covers four things: accessible websites, date ranges, authorized user lookups and credit usage. It sits beside analytics, workspace management and content workflows in the plugin, which serves AthenaHQ, a platform for measuring and improving how brands appear across AI answer engines.